**Stopping reference-image text from reappearing as captions in Seedance**

Words on a sign, a product package or a mural in a reference image can sometimes show up again in the generated video as a caption-style overlay, because Seedance 2.0's reference-to-video mode (R2V) redraws the text it extracts. One explicit pin, used alongside the usual no-music and no-subtitles directive, addresses this:

```
No music score. No subtitles or on-screen text.
Only the text that exists in @Image1 itself — no additional text overlays.
```

Both the observation and the fix come from the QuickDesign skill in the anthropics/claude-plugins-community repository.